`write:plugins` is the scope that lets an Enterprise Admin API key call the `POST` and `DELETE` endpoints of the Claude Enterprise Plugins API, such as uploading a plugin version or deleting a plugin. Its counterpart, `read:plugins`, is accepted by the `GET` endpoints and also covers marketplace validation. One key may carry either scope alone or the two together. These are not the only scopes that work: some endpoints accept others, and two further scopes allow reads.